A conference organizer is assembling a panel on how AI will change jobs. Her draft list has programmers, lawyers, and call center staff, and a colleague asks whether caregivers belong on it.

Alistair Stephenson, Chief Strategy and Impact Officer of the National Domestic Workers Alliance (NDWA), argued that they do. In Anthropic's Q&A "Building dignity-driven AI," he said domestic work and care work are not usually the first jobs people think about when they talk about AI disruption, "But they should be." He gave two reasons. Care, in his view, is one of the fastest-growing and most essential sectors of the economy. It also depends on human relationships, trust, judgment, and dignity that he said AI cannot replace. NDWA represents nannies, house cleaners, and home care workers.